To keep Claude Code from editing `.env` files or lock files, or to make it ask for confirmation around security-sensitive code, a project can use hooks, the automatic actions tied to tool events. The claude-automation-recommender skill from the claude-code-setup plugin (anthropics/claude-plugins-official) assigns all three protections to PreToolUse hooks. The first two are blocks, suggested when the codebase contains `.env` files or lock files respectively. The third is a confirmation requirement, suggested when the code is security-sensitive.